**Claude Creates Files and the Skills behind it**

Claude Creates Files is the capability that lets Claude create professional financial documents directly in the interface. According to the Claude Cookbook notebook "Claude Skills for financial applications" (published October 15, 2025), it is powered by the Excel, PowerPoint and PDF Skills. These are the same Skills that the notebook calls through the beta Messages API with the Anthropic Python SDK to build dashboards, portfolio analytics and reports.